Jonas, who builds internal tools for a furniture retailer, finds his Claude pipeline runs sluggish. Packages get installed from scratch each time, issues with one-line descriptions take several rounds of back-and-forth, and the project's rules file has grown into pages of history.

Claude Code for GitLab CI/CD, a beta integration maintained by GitLab, has three performance practices that match his complaints:

* Keep `CLAUDE.md`, the repository-root file of standards and rules that Claude reads during runs, focused and concise.
* Write clear descriptions for issues and merge requests, which cuts the number of iterations.
* Where possible, cache npm and package installs in the runners.

Jonas trims `CLAUDE.md` down to the rules still in force, asks teammates to describe the expected result in each issue, and sets up caching for package installs on his runners.